# Troubleshooting: my Create with Claude plugin isn't ready for Anthropic's directory

These entries cover plugins (packages of skills, commands, and connectors) made with **Create with Claude** in claude.ai or the Claude desktop app.

**I saved the plugin to my account. Can I submit it to the directory from there?**

Not in that form. The directory takes its plugins from a GitHub repository, and selecting **Save plugin** only adds the plugin to your account. Its files have to reach GitHub first.

**I never wrote any files, so I have nothing to push.**

Claude can hand them over. Go back to the conversation where the plugin was made and ask for it "as a plugin folder I can push to GitHub for the directory". Claude responds with a zip for you to download. Make the request in that original conversation.

**I have the zip but can't tell whether it is complete.**

Four items should be inside. The manifest is at `.claude-plugin/plugin.json`, and alongside it you should find a `skills/` folder, a `README.md`, and a `LICENSE`. Confirm each one before going further, then unzip the folder and review the manifest and README.

**The folder is in a private GitHub repository.**

Directory submission calls for a public repository. Push the plugin folder to a public GitHub repository, and after that follow the standard process for submitting a plugin.

**I only want colleagues to use it.**

A directory listing isn't required for that. On Team and Enterprise plans, the plugin's page lets you share it with specific people or with your whole organization.